**Q: Claude said its call to our gateway came back as HTTP 502, `upstream request failed`. That means nothing went through and I can just have it retry, right?**

Not necessarily. In Claude Tag's federated agent access, a 502 with the reason `upstream request failed` means Claude got no answer from the gateway or API it called. Either it couldn't connect, or the connection closed or timed out before a valid response arrived.

The request might have reached your service even though no answer came back. If the request changes data, check your own logs before you ask Claude to retry. To find the cause, check the host's public DNS record, its TLS certificate, and whether it's running and accepts traffic from Anthropic.